A microscopy technician tried to give Claude access to images on a USB stick, then on the department's shared drive, and couldn't grant either one in the Claude Science desktop app on Windows.

On Windows, the app can be granted only folders on local NTFS or ReFS drives. These locations can't be granted:

* network shares and mapped network drives
* FAT or exFAT drives, which include many USB sticks and memory cards
* a whole drive, such as `D:\`

He had two ways around it: copy the images to a folder on a local NTFS or ReFS drive and grant that folder, or attach the files in the chat.

This limit describes the standalone desktop app, which has closed. Access ended on December 16, 2026 (January 8, 2027 for Enterprise), and Claude Science is now in Claude.